**Getting the second, non-PHI organization for EFS**

*We understand that our current organization keeps the PHI traffic and that EFS goes in a second one. How do we actually get that second organization?*

Start with the Verification Portal. If it offers an organization for customer use, create or link the second organization there. If it doesn't, ask your Anthropic account team.

After you accept the terms, set up Enterprise Frontier Safeguards (EFS) in the second organization and onboard your customers there. It carries only traffic without protected health information (PHI), is set to **Customer use**, and is separate from your internal organization. The current organization continues to carry PHI traffic without EFS.